**We show a live "what the agent is doing" ticker. Anything to change in the prompt before switching our managed agent to Claude Opus 5.5?**

Yes: ask the agent to keep each progress update to a short sentence. On some models in Claude Managed Agents (beta), Claude Opus 5.5 included, longer text that the agent writes between tool calls might never reach your client. What arrives in its place is an `agent.thinking` event, which carries no text, where you would otherwise get an `agent.message` event.

A ticker that renders `agent.message` content would have nothing to display for those steps. The prompt change is only needed if you show these updates to users. Run your usual tasks on a copy of the agent first and watch which event types come through between tool calls.